**Continuing after `pause_turn`**

A Claude Messages API response with `stop_reason: "pause_turn"` means that the server-tool loop reached its iteration limit. To continue, build a new request in two steps. First, keep the earlier messages and add the response's `content` unchanged as an `assistant` message, including any `server_tool_use` block (a server tool call) that has no result block. Second, send the request with the same `tools` as before and put no user message after that `assistant` message. Requests that enable Resumable Messages, a beta feature, continue with a resumption token instead of these steps.